`claude-fable-5-2` and `claude-mythos-5-2` are the only advisor models allowed when the executor is Claude Fable 5.2 or Claude Mythos 5.2. In the advisor tool, which is in beta, the advisor has to be at least as capable as the executor that it advises. Anything else, Claude Fable 5.1 and Claude Mythos 5.1 included, produces a 400 `invalid_request_error`. Upgrade the executor and this field of the advisor tool definition together, in new conversations:

```json
{"model": "claude-fable-5-2"}
```